Quick write, the dictation feature that types spoken words into other apps, is part of Claude Desktop. It runs on three operating systems: macOS, Windows, and Linux (X11). According to the Claude changelog entry of December 17, 2026, quick write was rolling out in beta at that time on four plans, namely Free, Pro, Max, and Ultra.